Try again, the option used after an error or a crash in a task on the user's computer, was improved in Claude Desktop v20.10192.0 (2026-12-29). From that version, Claude was told not to repeat what it had already finished, such as a message that it had posted. The same release also changed commands that ran out of time in a task: Claude then saw what they had printed up to that point.